The owner of a dental supply business is meeting a lender and wants a statement of what the company owns and owes. He also wants to know whether the figures reconcile and how liquid the business looks.

With the Arfiti plugin added to Claude, the command for this is:

```
/balance-sheet
```

It presents the server's balance sheet from the Arfiti finance system together with its reconciliation verdict, which addresses his question about whether the numbers reconcile. The report also carries an earnings bridge and liquidity ratios, and the ratios are labelled. A comparison is available as an option. According to the plugin's listing, the command uses format_balance_sheet.py, while the balance sheet itself is the server's.